The token-to-CCU conversion is the point at which a negotiated discount takes effect on Claude Platform on AWS and Claude in Microsoft Foundry. A CCU, or Claude Consumption Unit, is the unit in which these platforms invoice usage, and its price remains $0.01 USD whether or not a discount exists. Anthropic rates usage in USD, applies the discount, and only then converts to CCUs, so the discount shows up as fewer CCUs metered.